**Refactoring note: one id helper for listed and streamed Managed Agents events (Java)**

Reconnect code for a Managed Agents session reads event ids in two places. The first is the history loop over `list(session.id()).autoPager()`, and the second is the live loop over the stream from `streamStreaming(session.id())`. Ids matter because an event may be present in both after a mid-session reconnect, and the client removes such repeats by comparing `id` values.

Both loops get the id the same way. A session event can be any of several variants, so the id is taken from raw JSON. `_json().orElseThrow().asObject()` yields an `Optional<Map<String, JsonValue>>`, and `.orElseThrow().get("id").asStringOrThrow()` turns that into the id string. The second step can move into an application-level helper.

```java
import com.anthropic.core.JsonValue;
import java.util.HashSet;
import java.util.Map;
import java.util.Optional;

static String idOf(Optional<Map<String, JsonValue>> obj) {
    return obj.orElseThrow().get("id").asStringOrThrow();
}
```

The four imports cover the SDK's `JsonValue` and the `HashSet`, `Map` and `Optional` types that the pattern uses. With the helper, the reconnect body reads as follows (direct stream iteration needs Java SDK 3.3.0+).

```java
try (var stream = client.beta().sessions().events().streamStreaming(session.id())) {
    var seenEventIds = new HashSet<String>();
    for (var past : client.beta().sessions().events().list(session.id()).autoPager()) {
        seenEventIds.add(idOf(past._json().orElseThrow().asObject()));
    }
    for (var event : stream) {
        if (!seenEventIds.add(idOf(event._json().orElseThrow().asObject()))) continue;
        // handle the new event
    }
}
```

Two properties must survive the refactoring. The set is populated from history before live tailing starts. The live loop also keeps testing the result of `add`, as in the unrefactored `if (!seenEventIds.add(obj.orElseThrow().get("id").asStringOrThrow())) continue;`, since that single statement remembers unseen ids and passes over known ones.